**Does the Claude + MongoDB RAG notebook save those Parquet files to disk? And if one download fails, does the whole thing crash?**

Nothing is written to disk, and a bad status code doesn't stop the loop. In the Claude Cookbook tutorial "How to build a RAG system using Claude and MongoDB" (March 6, 2024), the Python function `download_and_combine_parquet_files` sends the Hugging Face token as a bearer header with `timeout=60`. A 200 response is read in memory through `BytesIO`. Any other status prints the URL and status code.

```python
headers = {"Authorization": f"Bearer {hf_token}"}
all_dataframes = []
for parquet_file_url in parquet_file_urls:
    response = requests.get(parquet_file_url, headers=headers, timeout=60)
    if response.status_code == 200:
        parquet_bytes = BytesIO(response.content)
        df = pd.read_parquet(parquet_bytes)
        all_dataframes.append(df)
    else:
        print(
            f"Failed to download Parquet file from {parquet_file_url}: {response.status_code}"
        )
```